TRES Finance's ERP Post-Sync report (`POST_SYNC_JOURNAL`) has three uses in the catalog of the tres-report-advisor skill, which ships in the TRES Finance plugin for Claude Code. It supports sync reconciliation, comparing its rows against the ERP (enterprise resource planning system). It supports investigation of failed syncs, done by filtering on status = "failed". It also serves as an ERP audit trail.